**Q: I heard the Claude Code extension for VS Code does voice input, but I searched the Command Palette for it and nothing comes up. Is my install broken?**

An empty search is expected, because the dictation command isn't listed in the Command Palette. Its ID is `claude-vscode.toggleDictation`, and you trigger it from the keyboard: `Cmd+D` on Mac or `Ctrl+D` on Windows and Linux. The same keys start voice dictation and stop it.

The shortcut requires Claude to be focused. From the editor, first run the extension's Focus Input command to move to the prompt box. Its shortcut is `Cmd+Esc` on Mac, `Ctrl+Esc` on Linux, and `Alt+Y` on Windows, where it needs extension version 2.1.335 or later. Then press the dictation shortcut.